**Runbook: retiring one stored file from the Claude Files API (TypeScript)**

Use this procedure when an application no longer needs a file that it uploaded to the Claude Files API. Files remain stored until someone deletes them or until their optional expiry passes, so a file uploaded with no expiry stays until step 3 is run.

**Prerequisites.** Install `@anthropic-ai/sdk` 0.119.0 or later. The Files API has left beta, so every call below uses `client.files` without a beta header. The procedure does not apply on Amazon Bedrock or Google Vertex AI, where the Files API is not offered.

```typescript
import Anthropic from "@anthropic-ai/sdk";

const client = new Anthropic();
```

**Step 1: find the candidate.** Skip this step if the ID is already known. Otherwise, call `client.files.list()` without arguments and iterate over it with `for await`. Every pass yields a single file object exposing `id`, `filename` and `size_bytes`.

```typescript
for await (const f of client.files.list()) {
  console.log(`${f.id}: ${f.filename} (${f.size_bytes} bytes)`);
}
```

**Step 2: confirm the target.** When the ID came from a ticket or a log, check which file it belongs to. `client.files.retrieveMetadata` returns the metadata for that one file, which is enough to verify its name and size.

```typescript
const meta = await client.files.retrieveMetadata("file_011CNha8iCJcU1wXNR6q4V8w");
console.log(meta.filename, meta.size_bytes);
```

**Step 3: remove it.** Pass the confirmed ID to `client.files.delete`.

```typescript
await client.files.delete("file_011CNha8iCJcU1wXNR6q4V8w");
```